The agentic loop in Claude Code, in which Claude gathers context, takes action and verifies results, includes the user as a participant. Interruption is possible at any point in the cycle. A user who steps in can steer Claude in a different direction, supply additional context, or ask it to try a different approach to the task.